**The custom tools run fine through the session tool runner, yet I never see a word the agent says. Where does the text come out in Claude Managed Agents (TypeScript)?**

It comes on the event stream, as `agent.message` events. The runner from `client.beta.sessions.events.toolRunner` runs allowed custom tool calls and sends results, but it doesn't show messages, so printing belongs in your own event loop. An `agent.message` holds an array of content blocks, and you write out the ones of type `text`:

```typescript
case "agent.message":
  for (const block of event.content) {
    if (block.type === "text") process.stdout.write(block.text);
  }
  break;
```

That case goes in the `switch (event.type)` of the loop that reads `client.beta.sessions.events.stream(session.id)`. The code is the same with or without the runner.